Each listing submitted to a second-hand furniture marketplace goes to Claude as a message made of several blocks. The Java service that assembles these lists stops building on SDK v3 (API version `2026-10-21`), because the methods that accept block lists were renamed.

The new names apply to the builders of `MessageCreateParams`, `StructuredMessageCreateParams`, `MessageCountTokensParams`, and `BatchCreateParams.Request.Params`:

| v2 | v2 beta | v3 |
| --- | --- | --- |
| `addUserMessageOfBlockParams` | `addUserMessageOfBetaContentBlockParams` | `addUserMessageOfContentBlockParams` |
| `addAssistantMessageOfBlockParams` | `addAssistantMessageOfBetaContentBlockParams` | `addAssistantMessageOfContentBlockParams` |
| `addSystemMessageOfBlockParams` | `addSystemMessageOfBetaContentBlockParams` | `addSystemMessageOfBlocks` |

The system method breaks the pattern, so a single search-and-replace is not enough. The content class has a matching rename: `BlockParams` (`BetaContentBlockParams` in beta) becomes `ContentBlockParams` in `ofBlockParams`, `blockParams()`, `isBlockParams()`, `asBlockParams()`, and the visitor's `visitBlockParams`. For example, `isBlockParams()` becomes `isContentBlockParams()`.